**A design that reaches for `sessions` to produce a Word document**

A draft plan proposes creating an agent with `client.beta.agents`, plus `environments` and `sessions`, so that Claude can build a `.docx` file from a Messages API service. Those objects belong to Managed Agents and play no part here. An ordinary `client.messages.create(...)` call, sent with no beta header, can give Claude packaged instructions and files that it loads when the task calls for them. That package is an Agent Skill, in this case Anthropic's pre-built `docx` skill, enabled through `container` alongside the code execution tool.